**`guest_policy` in the Claude Tag API**

`guest_policy` controls what Claude does while a Slack guest is in the channel. It takes a guest policy object. The nearest level's value applies, checking the channel, then its workspace, then the organization's Slack defaults. If no level sets it, the value is:

```json
{"type": "restrict"}
```

The setting is part of the Claude Tag API, which is in beta and available to Claude Enterprise organizations only.